A backend engineer installs a new Go binary and her sandboxed agent on Windows runs it at once. Then she adds a pnpm shim, and the agent cannot read it. The difference puzzles her.

Anthropic Sandbox Runtime (Windows alpha) grants a listed profile directory such as `go` whole, with one inheriting entry, so later additions are readable immediately. The exception is a directory where an excluded path could lie beneath. It can only be listed and passed through, and its children are granted one by one. This applies to `.cargo`, `.config\git`, `.gradle`, every child of `%LOCALAPPDATA%` and `%LOCALAPPDATA%\Microsoft`, and every application directory directly under `%LOCALAPPDATA%\Programs` and `%LOCALAPPDATA%\Microsoft\WinGet\Packages`, where an embedded browser profile may live. `Programs\nodejs`, VS Code, `pnpm` and Volta are among them.

She closes every sandbox session and runs `srt-win profile grant` again.